**Worked example: connecting Limble with Claude for Manufacturing**

A plant using Anthropic's Claude for Manufacturing plugin asks whether Limble can be connected. The plugin's custom-connector skill uses this case as its model of a finding stated before anything is built.

*The finding.* According to the skill, Limble already publishes a hosted MCP server. That places it at Tier 1, the vendor MCP rung at the top of the skill's access ladder, with nothing to build. Limble is not one of the plugin's four supported connectors, so it is added for that plant. It gives assets, work orders and maintenance history in real time.

*The setup.* A Limble Super User generates an API key at Settings → Configuration → API Keys. The secret is shown once. The client ID and secret are sent as two headers and set as two variables in the environment the connector runs in:

```
Headers:      Limble-Client-ID    Limble-Client-Secret
Environment:  LIMBLE_CLIENT_ID    LIMBLE_CLIENT_SECRET
```

*The registration.* The table in `reference/known-systems.md` does not say how a plant registers the vendor's MCP address with Claude, so Claude is told not to invent a menu path or write "ask your admin to enable it." It gives the address and what it needs, and says that whoever manages connectors for the plant's Claude account registers it as a custom connector.

*The limit.* Write scope for closing out work orders isn't confirmed publicly. The plant should plan on the `breakdown-diagnosis` skill drafting an update that the technician applies, rather than updating the ticket itself.

*Afterwards.* Once connected, the system's `### Systems` line in the plant profile is recorded as `live (custom)` through the `onboarding` skill's reconfigure. Every skill that reads "CMMS connector live" or "CAD connector live" then takes its live path.